**Can I get my MCP extension proposal reviewed on the spec text alone and write the code later?**

No. Under SEP-2133, the Final-status Model Context Protocol extensions proposal created 2025-01-21, an Extensions Track SEP (the proposal type for official extensions) MUST have at least one reference implementation in an official SDK before review. The requirement ensures the extension is practical and implementable.

Before you submit, the proposal SHOULD also be discussed and iterated on in a relevant working group. The review itself is done by the Core Maintainers, who have final authority over whether it is included as an Official Extension. SEP-2133 is a historical record of the accepted design, so check the current specification for later changes.